# Test plan: mid-turn typing in a Claude Sonnet 5.5 agent

**Scope.** The harness, meaning the code that runs the tool loop, lets users send messages while Claude Sonnet 5.5 is partway through a multistep turn. That feature puts text right after tool results, which the model can mistake for prompt injection: malicious instructions smuggled in through content it reads.

**Failure signal.** The model says that a tool result contained text posing as the user's message, and it either ignores the message or asks the user to confirm it.

**Test 1: placement.** Type "skip the archived folder" during a file search and inspect the next request. It fails if the words sit inside a `tool_result` block, the placement Claude Sonnet 5.5 misreads most often. It also fails if they arrive as a mid-conversation system message directly after a tool result.

**Test 2: order.** Trigger a user message and a harness reminder on the same step. The expected layout is:

```text
user message
  tool_result block(s)
  text block: the user's words, after the last tool_result
mid-conversation system message
  the harness reminder
```

The reminder and the user's words must never share a block.

**Test 3: per-step text.** Confirm that the harness doesn't append instructions or context after tool results on every step. An occasional one-turn reminder is much less frequent. If the failure signal still follows a reminder, send it less often and rerun.

**Test 4: countdowns.** Confirm that no homemade token or budget countdown follows tool results, since it would land there on every tool call. Task budgets (in beta) supply a similar countdown and haven't been seen to cause the misread. Should the failure signal appear while a task budget is set, repeat the session without one.